The `data-consolidate` skill in Claude for Manufacturing handles a total lack of routing data, meaning no routing connector and no routing file, by naming the `routings` tab as missing instead of leaving it empty. An empty routings tab would read as "this part has no operations." The same rule holds for `operation_actuals`. The skill also tells Claude to say in one line which quoting rungs are removed: without routings, the `quote-build` skill starts at closed-job actuals, and without either, it starts at a geometry-derived or first-principles estimate.